**The `source` object of an image block**

`source` tells the Claude Messages API where an image block's picture comes from, and it has two supported types. With `"type": "base64"`, the object also holds a `media_type`, such as `image/jpeg`, and the encoded `data`. With `"type": "url"`, it holds the image's `url`. Both shapes appear below in Python, where `image_data` stands for a base64-encoded string:

```python
base64_source = {"type": "base64", "media_type": "image/jpeg", "data": image_data}
url_source = {
    "type": "url",
    "url": "https://platform.claude.com/docs/images/vision-example.jpg",
}
```